# How to Try the On-Call Kit and Test a Skill Change

Anthropic's On-Call Kit (anthropics/oncall-kit) holds the playbooks, templates and guided setup behind the post at claude.com/blog/ai-ci-cd-on-call on building a CI on-call with Claude. It includes a fixture that runs in about 10 minutes, with no connections and no admin work.

**First run**

1. Clone the repository anywhere.
2. Open Claude Code in it.
3. Paste the one instruction from `test-fixtures/RUNBOOK.md`.
4. Watch the whole setup run against a fictional team's 48-incident history: mining, playbook drafting, the sign-off gates and a graded validation against an answer key.

Nothing real is touched, so stopping at this point leaves nothing to clean up.

**What the stages rehearse**

In a real setup, mining reads the team's own alert threads, pager history and postmortems and drafts playbooks from what the team actually did. The team then reviews and corrects those drafts. Each mined claim carries a *provenance tag*, an annotation giving the number of incidents that support it, such as `(seen 2×, unverified)`.

The Validate phase relies on *holdouts*, past incidents deliberately excluded from playbook drafting so that they work as unseen tests. A real deployment adds a further trial, the *shadow period*, in which Claude posts diagnoses to a review channel while humans handle incidents as before. It goes live only once its answers prove reliable.

**Regression testing**

A *skill* in this kit is a markdown instruction file telling Claude how to do a single job, for instance triaging an alert or writing a handoff, and skills are reviewed and edited like code. The fixture serves as their regression test:

1. Change a skill.
2. Re-run the fixture.
3. Diff the result against the answer key.